**How does the Code Review Plugin decide that a finding is solid? And if it cites my CLAUDE.md, does the rule really have to be written there?**

It does. For issues based on CLAUDE.md, the repository's guideline file, the scoring step in Anthropic's Code Review Plugin verifies that the guideline explicitly mentions the issue. More generally, each issue is scored independently on a scale of 0 to 100, and the score takes into account the strength of the evidence and verification. A threshold, 80 by default, then filters out the low-confidence issues, so that those scoring below it are left out of the review.